# Troubleshooting: Claude won't control the screen in the Claude Desktop Code tab

**Symptom.** You ask Claude in the **Code** tab of Claude Desktop to operate a desktop app, and computer use, the feature that gives Claude screen control, doesn't work.

**Is the feature switched on?** It has to be enabled in the app's Settings before you make the request. On macOS the setting alone is not enough: grant both the Screen Recording and Accessibility permissions.

**Do your platform and plan qualify?** Computer use is offered on Windows and on macOS 14 or later. Pro, Max and Ultra plans have it, and Team and Enterprise plans have it as a public beta. It also depends on the Claude Desktop app being open and running.

**Are you on Team or Enterprise?** Compare your app version with v18.33141.0, the minimum for those plans. Then ask an Owner whether computer use is turned on in **Organization settings > Capabilities**, a step that needs an Owner. If the Owner can't enable it, your organization may be among those that can't turn computer use on.

**Was the task running or testing an iOS app?** Then nothing is wrong. Claude Desktop opens its dedicated iOS Simulator pane for that work rather than taking over your screen. Because the pane involves no screen control, it functions even when computer use has never been enabled, and the checks above aren't needed for it.